Console wizard or Admin API: both routes take the same input when you tell Claude Platform about an Idira Secure Workload Access (SWA) trust domain for Workload Identity Federation. You supply a name, the trust domain's issuer URL and discovery mode. For tenant subdomain `acme` and trust domain `prod.example.com`, that looks like this:

```json
{
  "name": "swa-prod",
  "issuer_url": "https://acme.secretsmgr.cyberark.cloud/api/swa/trust-domains/prod.example.com",
  "jwks": { "type": "discovery" }
}
```

The resource created from this body is the federation issuer.